**I made a Claude Desktop link to our shared dev machine and put my own login name in the host part. Now I want to post it for the whole team. Is that fine as is?**

Take the username out before you share it. The `ssh_host` parameter of a `claude://code/new` link accepts either `host` or `user@host`, written the same way as in Claude Desktop's **SSH host** field. For a link that several people will open, use the plain `host` form so that each person logs in under their own account:

```text
claude://code/new?ssh_host=build.example.com
```

The `user@host` form remains valid when you do want to name a username. These SSH links open Desktop's new-session page for the remote host and require Claude Desktop v2.110.0 or later.